The `display` setting of the thinking configuration decides whether a developer can read Claude's reasoning during computer use. Models that support the `computer_toolset_20260801` toolset, such as Claude Sonnet 5 and Claude Opus 5.5, omit thinking text by default. Setting the value below returns summarized thinking, which helps in understanding the model's reasoning and identifying potential issues, including mistaken or hallucinated screen coordinates.

```
display: "summarized"
```